Claude Code plugins were built, by Anthropic's account, to make sharing easier. Slash commands, agents, MCP (Model Context Protocol) servers, and hooks are extension points, meaning ways to customize the experience of using Claude Code. In its October 9, 2025 announcement, Anthropic said that as it rolled these out, it had seen users build increasingly powerful setups that they wanted to share with teammates and the broader community.